**I want to leave Claude Code running unattended, maybe with `/goal`. Anything I need in place first?**

You need a verification loop: a check that Claude can run, such as a test suite, a build, or a screenshot comparison, and iterate against until it passes. In Claude Code this is the prerequisite for `/goal`, for unattended runs, and for dynamic workflows. The reason is the same in all three cases. With no such check, nothing but the agent itself decides that the agent has finished. Choose the check and give it to Claude before you step away.